A coworker's snippet for a dog-grooming salon's appointment reminders names the model with `anthropic.` in front. The developer pasting it into a Python service pauses, because this service uses Claude Platform on AWS, Anthropic's own service reached through AWS infrastructure, and the snippet came from an Amazon Bedrock project.

The prefix has to go. Model IDs that start with `anthropic.` belong to Bedrock, which AWS operates. Claude Platform on AWS takes the plain first-party string with no provider prefix, such as `claude-sonnet-5-6` or `claude-opus-5-6`.

```python
from anthropic import AnthropicAWS

client = AnthropicAWS()  # reads AWS_REGION and ANTHROPIC_AWS_WORKSPACE_ID
client.messages.create(
    model="claude-sonnet-5-6",
    max_tokens=1024,
    messages=[{"role": "user", "content": "Remind Biscuit's owner about Friday's trim."}],
)
```

Running on AWS does not determine the format. The offering being called does: bare IDs for Claude Platform on AWS, prefixed IDs for Bedrock.